An IT administrator named Tomás manages AI access for a manufacturing firm with engineering offices in several countries. The firm uses Claude via AWS AI Factories, and teams in two of those offices have asked him whether they can work with Claude Fable models. Tomás was about to send one company-wide reply, assuming that the answer would be identical everywhere.

That assumption is unsafe, because for Claude via AWS AI Factories, access to Claude Fable models varies by geography. What holds for one location may not hold for another. The way to get the details is to contact the firm's Anthropic account team. Tomás writes to the account team, lists the countries where his offices operate, and asks about Claude Fable model access through AWS AI Factories in each one. He replies to the two engineering teams once he has that information.